While trimming a request wrapper, Henrik, a backend developer at an online retailer, finds two Anthropic headers on the call that looks up his company's webhook. He wants to know which one the call can do without.

The call is Get Organization Webhook Endpoint in the Claude API, `GET /v1/organizations/webhooks/{webhook_endpoint_id}`, which retrieves a webhook endpoint belonging to the organization rather than a workspace. Its two headers differ:

- `anthropic-version` is an optional string, for example `2026-10-21`.
- `anthropic-beta` is an array of `AnthropicBeta` values and must include `webhooks-2026-10-07`.

Henrik may keep or drop the version header. The beta header stays, because without `anthropic-beta: webhooks-2026-10-07` the API returns `404`, exactly as if it did not exist. The feature is in beta, returns `404` until Anthropic turns it on for the organization, and is not available to organizations with HIPAA readiness enabled.